The `/scrape` command of the Zyte Web Data plugin for Claude Code walks the user through five stages. According to the plugin's marketplace listing, they are:

1. Defining the extraction schema
2. Analyzing the website structure
3. Creating a Scrapy project
4. Generating page object code
5. Assembling the spider

The command is run with a URL and a description of the data to extract.